**One instance shapes the instructions, another does the work**

Writing good instructions for an agent and finding out whether those instructions hold up are separate jobs. The recommended way to build an Agent Skill, a package of instructions centered on a `SKILL.md` file, gives each job to its own Claude instance. The instance that helps draft and improve the instructions is called Claude A. The one that loads the Skill and performs real tasks with it, thereby testing it, is called Claude B.